**The Client secret helper script field**

**Client secret helper script** takes the full path of a script that prints the OAuth client secret for a Claude Desktop managed MCP server. For servers set up in the Enterprise Admin Console, it handles any required secret other than that of a Google **Desktop app** client, and the secret stays on the device. The script has to be installed on every device, in a folder that only administrators can change. The console stores just the path, so the script itself is distributed through device management.